Amara is a compiler engineer who just switched her Claude Code sessions to Fable 5.2. Opus used to weigh in before she accepted a design, and now it doesn't.

The second opinion came from the advisor tool, a deprecated feature that lets the main model consult another model at key moments. Claude Code doesn't apply an Opus or Sonnet advisor to a Fable main model. Only Fable advisors are accepted, and the version matters:

| Main model | Accepted advisors |
| - | - |
| Fable 5 | Fable 5.2, Fable 5.1 or Fable 5 |
| Fable 5.1 | Fable 5.2 or Fable 5.1 |
| Fable 5.2 | Fable 5.2 |

On Fable 5.2, her one option is Fable 5.2 itself, which she can select by running `/advisor` to open the picker. Fable 5.2 requires Claude Code v2.1.321 or later, and all Fable models require Fable access.